# Briefing: invites and service accounts in the Claude API beta

**Scope.** This briefing covers two resources under `/v1/organizations` in the Claude API beta reference: invites, which ask a user to join the organization, and service accounts.

**Invites.** Four endpoints handle them. Create Invite, `POST /v1/organizations/invites`, invites a user to join the organization by email. List Invites is the `GET` on that path and returns the organization's invites. For a single invite, the ID goes in the path: Get Invite is `GET /v1/organizations/invites/{invite_id}`, and Delete Invite is `DELETE /v1/organizations/invites/{invite_id}`, which deletes an invite that is still pending.

**Service accounts.** Creation and listing follow the same pattern of one path with two methods:

```
POST /v1/organizations/service_accounts
GET  /v1/organizations/service_accounts
```

The `POST` creates a service account and the `GET` lists the existing ones.

**Credential to prepare.** An Admin API key will not work for service accounts. Both calls above, and every other endpoint under `/v1/organizations/service_accounts`, require an OAuth access token with the `org:admin` scope. One way to get that token is this command:

```
ant auth login --scope org:admin
```

A workload identity federation (WIF) rule is the other accepted origin for the token. The reference points to the guide "Manage WIF with the Admin API" for each of the service account endpoints.